People looking for what their coworkers have built with Claude and people looking for ideas from other creators are served by two different pages. A company on a Team or Enterprise plan has a page of its own for artifacts, meaning dashboards, calculators and other things described to Claude and built by it. Everyone else, along with those same employees, can browse a public page, except in the EU and UK, where it isn't offered. Both are versions of Claude's Explore page.